**Q: Reading documentation doesn't stick for me. Is there a hands-on way to learn what Claude can do?**

Two interactive options are named in a reference answer in Anthropic's Claude Cookbook guide on retrieval augmented generation (RAG), published July 2, 2024. One is the Claude Cookbooks, which are interactive Jupyter notebooks. The other is the Developer Console with its prompt generator tool. The RAG guide is an example of a cookbook: it walks through building a basic RAG system, creating an evaluation suite, and improving results with summary indexing and re-ranking. To run that particular notebook you need API keys from both Anthropic and Voyage AI. The pairing of Cookbooks and Developer Console reflects what the guide recorded in July 2024.